Testing whether an Agent Skill triggers correctly requires recording two things per test case: what the user says, and whether the skill is expected to load. In JSON, the prompt goes in a string named `query` and the expectation goes in a boolean named `should_trigger`, with one object per case inside an array:

```json
[
  { "query": "I've got a spreadsheet in ~/data/q4_results.xlsx with revenue in col C and expenses in col D — can you add a profit margin column and highlight anything under 10%?", "should_trigger": true },
  { "query": "whats the quickest way to convert this json file to yaml", "should_trigger": false }
]
```

These eval queries can be saved in a file such as `eval_queries.json`.